An organization that wants to analyse its current HR data inside Claude needs a link between Claude and the live records about its people. The Claude Marketplace lists a plugin for this purpose called Shapes. Its connector is named Shapes MCP, and the listing states that it "connects Claude directly to your live HR data", which the tagline also calls "people data".